This Python request to Claude's MCP connector (beta) sets the beta flag and defines a remote MCP server, yet it fails validation:

```python
client.beta.messages.create(
    model="claude-opus-5-6", max_tokens=1024,
    betas=["mcp-client-2025-11-20"],
    mcp_servers=[{"type": "url", "url": "https://example/sse", "name": "example-mcp"}],
    messages=[...],
)
```

Nothing in it references the server from `tools`, and the Claude API treats that omission as an error. The fix is one more argument containing an `mcp_toolset` entry with the server's name:

```python
tools=[{"type": "mcp_toolset", "mcp_server_name": "example-mcp"}]
```